Priya runs the platform team at a logistics company. Her nightly deployment job currently borrows a teammate's personal login, and it breaks whenever that teammate is away. She wants the job to have an identity of its own in the company's Anthropic organization.

The Claude API has an endpoint for this, Create Service Account. It creates a service account, which is a named non-human identity inside the caller's organization. The method is `POST` and the path is `/v1/organizations/service_accounts`, so the full address is:

```
POST https://api.anthropic.com/v1/organizations/service_accounts
```

Priya sends a JSON body with a `name` such as `nightly-deploy`. The call must carry an OAuth access token with the `org:admin` scope, because Admin API keys are refused here. The new account belongs to the organization of whoever made the call, and workload identity federation rules can then target it.